The context window of a Claude model is the same size on Claude Models on Google Cloud (Anthropic managed) as on the Claude API. This offering is the Claude API run by Anthropic and accessed through a Google Cloud project. The limit is set per model, so the figure to plan around is the one that the particular model has on the Claude API.